The person who writes internal AI guidance at a logistics company has benchmark results for many models and settings. Busy staff will not study them, while a few specialists resent being boxed in.

Bradley Axen, who works centrally on how Block does AI as its Head of AI Capabilities, described his approach in an Anthropic interview dated October 8, 2026. He wants recommendations that are really clear, and his example was: "Use this model on high as the default for this kind of task." Here "high" is an effort level; Block checks every effort level of every model for each use case it benchmarks. Axen added two parts to the recommendation itself. The tools have to apply such choices automatically as much as possible, and experts should be left to explore when they want to. He also said a big part of Block's goal is to operate efficiently by default.